**Case study: adding a second platform to a service with client-side fallback**

A team ran a summarizer on the Claude API with client-side fallback, the SDK middleware that retries a refused request on listed models. They planned a second client for Microsoft Foundry and first checked availability. The feature is in beta on Microsoft Foundry, as it is on the Claude API, Claude Platform on AWS, Amazon Bedrock, Amazon Bedrock (bedrock-runtime), and Claude Models on Google Cloud, whether Anthropic managed or Google managed.

The two clients got fallback lists of different lengths, and the team passed both the same state object, which records the model that answered. The SDK reported that the state's index was out of bounds. The state had been shared with the middleware that had the longer list. The team created a separate state for each client, and the error went away.

A second failure came from an old helper that still put `fallbacks` on its requests. That parameter and the middleware serve one purpose, so the SDK raised an error saying `fallbacks` isn't supported with the middleware, and the request was never sent. The team could have sent those requests from a client without the middleware. They chose to remove the parameter.

To verify the result, they read responses that followed a refusal. The `model` field and the `fallback` blocks identified the models that had run. They used non-streaming responses to check `usage.fallback_credit`, which shows whether the fallback credit applied.